**Decision guide: look-alike pairs of Claude Code settings**

Several Claude Code keys come in pairs with similar names or subjects. One question separates each pair. Below, "any file" means user, project, local or managed settings, and "managed" means the settings an organization deploys.

**Are you adding CLAUDE.md instructions or leaving files out?** To give the whole organization a set of CLAUDE.md instructions, use `claudeMd`, which only managed settings can carry. To have memory loading skip specific CLAUDE.md files, use `claudeMdExcludes` in any file.

**Which transcripts need a limit?** The number of days Claude Code holds transcripts before deleting them is `cleanupPeriodDays`, valid in any file. For an age limit in days on transcripts from the Code tab of Claude Desktop, choose `desktopSessionCleanupPeriodDays`, which is restricted to user or managed settings.

**Who should be kept off external pages in the desktop Browser pane?** If the answer is Claude's tools, the key is `browserExternalPageTools`. If both people and Claude should be confined to localhost, the key is `disableBrowserExternalNavigation`. An organization sets either one in managed settings only.

**What does your Bedrock credential command do?** A command that refreshes expired credentials in `.aws` goes in `awsAuthRefresh`. A command that hands over Bedrock credentials as JSON goes in `awsCredentialExport`. Scope does not separate these two, since any file accepts both.